To learn which OIDC federation rules have been archived, read the Claude API's compliance activities feed at `GET /v1/compliance/activities`. Such a rule lets a federation issuer's tokens authenticate as a user, an OAuth app or a service account, and archiving one produces its own entry. That entry names the rule by its tagged ID in `federation_rule_id`, and its activity type is `platform_federation_rule_archived`.